**On a `409 plugin_name_taken`, our script automatically pushes a new version to whatever `details.plugin_id` comes back. Safe?**

Not always. From `POST /v1/organizations/plugins` in the Plugins API (Claude Enterprise organizations), `plugin_name_taken` says the name is already used in that marketplace, and the plugin holding it might be someone else's work.

If one of your own earlier attempts could have created the plugin, start by finding out whether that upload was stored. Upload a version to `details.plugin_id` only once you know it is the plugin you intended to update. If it is a different plugin, or the error has no `details.plugin_id`, change the `name` in the manifest and upload under the new name.